**Directory connector and custom connector**

A directory connector is an MCP server that Anthropic has reviewed and listed in its directory. A custom connector is an MCP server that reaches Claude another way: a user or an organization Owner adds it by entering the server's URL, and Anthropic does not review it. The two routes are not exclusive. A developer with an MCP server can get it listed in the directory, hand it out as a custom connector, or use both forms of distribution.